**Passing reasoning back when Claude calls tools**

A developer may want Claude both to reason and to call tools, whether the task needs a single call or several of them. Claude Platform permits this pairing through adaptive thinking. The point to get right is the handling of thinking blocks, the blocks that hold Claude's reasoning, since the application has to pass them back correctly when tools are involved. The Claude cookbook guide on this subject is titled "Use thinking with tools."